**`/login` and the Max, Ultra, or Pro error in Claude Code**

The `/login` command in Claude Code lets a user redo the sign-in. It is the fix for members of a Team or Enterprise plan who are told that Claude Max, Ultra, or Pro is required to connect to Claude Code. That message indicates the wrong login method was selected on the Claude Code setup screen. Run the command again and pick the account associated with your primary work email address:

```
/login
```